Setting a set number of tokens aside for Claude's reasoning is no longer possible on Sonnet 5 and later, Opus 4.7 and later, or Fable and Mythos 5, 5.1 and 5.2: the Claude API rejects such a request with status 400. PHP code that still does it on Sonnet 4.6 or Opus 4.6 is using a deprecated option. The option in question is `['type' => 'enabled', 'budgetTokens' => N]`, and the Anthropic PHP SDK fix on all these models is adaptive thinking.

```php
$message = $client->messages->create(
    model: 'claude-opus-4-8',
    maxTokens: 16000,
    thinking: ['type' => 'adaptive'], // not 'enabled' with 'budgetTokens'
    messages: [['role' => 'user', 'content' => 'Solve: 84 * 196']],
);
```